**Common OTLP configuration and Claude Code traces**

The common OTLP (OpenTelemetry Protocol) configuration in Claude Code covers the endpoint, protocol, headers and mTLS, meaning authentication with client certificates. Traces, which are in beta, reuse these settings. Variables such as `OTEL_EXPORTER_OTLP_ENDPOINT`, `OTEL_EXPORTER_OTLP_PROTOCOL` and `OTEL_EXPORTER_OTLP_HEADERS` therefore apply to spans too. One caution concerns machines with managed settings: there, Claude Code may remove per-signal credentials and endpoints that a developer set, and it does so at startup.